The Verification Portal for Claude Platform can verify an Azure subscription and still not link it. In that case, keep the Azure setup untouched, since the access check already passed. What comes next depends on who uses Claude. If your own customers use Claude through your product, don't attempt the link again; contact your account team. In other cases, follow the specific message that the portal shows.